A trailing hyphen is valid for two of the four secret managers that a self-hosted Claude Managed Agents server supports: `azure_key_vault`, where it is the only option, and `gcp_secret_manager`, where an underscore is also allowed. A trailing slash is what the other two, `hashicorp_vault` and `aws_secrets_manager`, require. The rule concerns the last character of `secret_store.prefix`, the text that starts the name of each secret the server creates. So `prod_` suits only the Google Cloud store.